Priya, a penetration tester, inherits an audit of a mail server halfway through: the first phase is finished and she wants to see what the next phase starts from. In the Claude Security plugin for Claude Code, the attack-surface-analysis skill answers this with a file. Stage 1, Default Attack Surface Reduction, writes `handoff.md` for stage 2, following the specification in SKILL.md. Priya will find eight items in it: the pin (the reference that every reachability claim is relative to), the entry points, what the default configuration actually enables, the confirmed candidates at one line each with their axis movement, the gates, regression.patch, summary numbers and open items. Candidates are pieces of code reachable by default but unused by default functionality, gates are the patches restricting them, and axis movement records a change such as 0-click to 1-click.